**OTLP endpoint** is the Enterprise Admin Console field that names an OpenTelemetry collector. Once it's filled in, Claude Code sends a signed-in developer's OpenTelemetry data only to that collector, and the console's OTLP fields replace the computer's OpenTelemetry address, protocol, resource attributes, and content settings. Setting `CLAUDE_CODE_ENABLE_TELEMETRY` to `0` on the computer doesn't stop the export; the admin turns it off in the console's JSON. `OTEL_LOG_ASSISTANT_RESPONSES` set to `0` on the computer is still honored, with some limits.